The advisor tool (beta) is what lets a smaller executor model escalate hard decisions to a stronger Claude model. How you enable the advisor strategy depends on where the agent runs:

- Claude API requests: add the advisor tool to the request.
- Claude Managed Agents: give the session an advisor.
- Claude Code: it also supports escalating hard decisions with the advisor tool.

Turning it on makes advice available, but it helps only when the executor consults the advisor.